**Q: I'm only running the airline tasks in tau2-bench and never touch anything voice-related. So the missing `audioop` module on Python 3.13 shouldn't affect me, right?**

It does affect you. The module `tau2.voice.utils.audio_preprocessing` imports `audioop` unconditionally, and tau2-bench's base import chain loads that module:

`tau2.cli` → `runner` → `evaluator` → `agent.base.streaming` → `voice.utils.audio_preprocessing`

Because the chain starts at the command-line entry point, the domain you choose makes no difference. Python 3.13 dropped `audioop` from the standard library, so every `tau2 run` on 3.13 crashes with `ModuleNotFoundError: No module named 'audioop'`. The setup guide for Anthropic's "Picking the Right Model" workshop traces this chain and gives `pip install audioop-lts` as the fix. On Python 3.12 the step is unnecessary.